`workflow_run_id` is included in every `session.thread_created` event, which Claude Managed Agents (beta) emits when a multiagent thread is created. For a workflow run's thread it holds the ID of the run. For all other threads it is `null`, and the SDKs represent that value as follows:

```
Python  None
Ruby    nil
Java    Optional.empty()
Go      ""
```